A bill total tells Devon, operations lead at an architecture firm, very little. He administers the firm's Claude Enterprise account and wants to know what the money produced, and which people and teams produced it.

The Claude Enterprise analytics dashboard reports usage and cost by group and by user. Next to what the work cost, it shows output such as artifacts created, files edited, and skills and connectors used. Because output and cost appear side by side, Devon can look at the design team or at one project manager and see both what was made and what was spent making it. If one group's spending is high, he can check on the same dashboard whether that group also edited many files or created many artifacts before he raises the matter with its manager.